Dmitri is adding a chatbot to a Rust tool for a hospital cafeteria's inventory. His program will only call tools on an existing server that it launches as a subprocess. It will never offer tools of its own, and he wants his dependency declaration to reflect that.

His program is a Model Context Protocol (MCP) client, so it needs only the client half of `rmcp`, the Rust MCP SDK. The Rust version of the tutorial "Build an MCP client" (docs version 2026-07-28) declares exactly that in `Cargo.toml`:

```toml
rmcp = { version = "3.4", features = [
    "client",
    "transport-io",
    "transport-child-process",
], default-features = false }
```

The declaration turns off the crate's default features with `default-features = false` and lists three features by name. The result is the client half of `rmcp` over a child-process stdio transport, which matches how Dmitri's program reaches its server.